For frames stored in a raw YUV file, the Send Raw Video example of the partner-built Zoom plugin (Windows Video SDK skill, anthropics/knowledge-work-plugins) shows how to fetch a single one by index. A binary `std::ifstream` is positioned at `frameIndex * frameSize`, where `frameSize` covers all three planes, and the planes are copied into separate buffers in the order Y, U, V. Success is reported through `file.good()`. The function that does this is `LoadYUVFrame`:

```cpp
bool LoadYUVFrame(const std::string& filename, int frameIndex,
                  char* yBuffer, char* uBuffer, char* vBuffer,
                  int width, int height) {
    std::ifstream file(filename, std::ios::binary);
    if (!file.is_open()) return false;
    size_t ySize = width * height;
    size_t uvSize = ySize / 4;
    size_t frameSize = ySize + uvSize * 2;
    file.seekg(frameIndex * frameSize);
    file.read(yBuffer, ySize);
    file.read(uBuffer, uvSize);
    file.read(vBuffer, uvSize);
    return file.good();
}
```